# Reference: customer-owned storage events

Customer-owned storage means buckets that your organization provides, which the Admin API calls External Storage. Organization webhooks, in beta on the Claude API, report on these buckets with two event types:

| Event | Sent when |
| --- | --- |
| `external_storage.failed` | A bucket fails Anthropic's daily check. |
| `external_storage.recovered` | The bucket passes a check again after Anthropic sent `external_storage.failed`. |

**Origin.** The daily check is the sole trigger, and you can't request a test event.

**Coverage.** The check includes every bucket that a workspace uses for Sealed Safety Data. It also includes every bucket in the `draining` status, meaning one that workspaces have stopped using. A bucket that receives only Transcripts and Safety Cases shouldn't be monitored through these events.

**Payload.**

```json
{
  "type": "event",
  "id": "whe_2b7e9d4c1a6f8035e2d9b6c3a0f51e84",
  "created_at": "2026-12-02T06:41:19.305127Z",
  "data": {
    "type": "external_storage.failed",
    "id": "estrg_01SDCCSbTxrXDpWc1phhtcfK",
    "organization_id": "org_011CZkZBj9RsYd3wNcHvKq6t"
  }
}
```

The bucket's ID is in `data.id` and begins with `estrg_`. The reason for the failure is absent, and so are the workspaces that use the bucket.

**Email.** On failure or recovery, Anthropic usually also writes to the members whose role lets them manage encryption keys, such as `admin`. These emails don't require your organization to have an encryption key.

**Prerequisite.** The webhook events reach only organizations that have organization webhooks turned on. An organization that can use customer-managed encryption keys has them, unless HIPAA readiness is enabled, which rules them out. One that has only customer-owned storage, without HIPAA readiness, requests access from its Anthropic account team.